**Q: I'm fairly new to all this, so bear with me. If I connect Oxford Economics to Claude and want a written explanation drawn from their reports, EconomicAnalysis is the tool for that, right?**

Yes, that is the right one. EconomicAnalysis is one of the two tools in the Oxford Economics MCP connector, a plugin in the Claude marketplace, and it provides narrative answers grounded in Oxford Economics reports and research. "Narrative" here means prose: an answer written out in sentences and resting on what Oxford Economics has published. Numerical data and forecasts come from the connector's other tool, EconomicData, so a request for figures belongs there.